A nonprofit's office manager asks Sana for a custom export option, and the product team has decided not to build it. Sana wants to say no clearly without souring the relationship.

Declining a request is one of the situations covered by the `/draft-response` skill in Anthropic's customer-support plugin, and the same approach applies to a feature request, a discount or an exception. The reply acknowledges the request and its reasoning, is honest about the decision, and explains why without being dismissive. It offers alternatives when possible and leaves the door open for future conversation.

Sana can use one of the skill's example invocations:

```
/draft-response Responding to a feature request we won't be building
```

Claude then produces a draft and offers changes afterward, such as a more empathetic or more direct tone.